`replay-theater` is one of the Claude Code mods in the anthropics/claude-code-playground GitHub repository, kept under `claude-code/mods/`. It lets the user step through the file edits that Claude made in the last turn, presenting them one diff at a time. As a mod, it is a plugin with a hooks module that can draw its own UI, and it is published as a personal setup shared as-is.